Daniel handles developer relations at a startup that has just launched a hosted tool built on the Model Context Protocol (MCP). He has drafted a launch announcement with a sign-up link and is looking for places where MCP developers gather.

He should leave the MCP Contributor Discord off his list. Marketing products or services on that server is not allowed. It is meant for people working on the protocol and its projects, and it is where discussion of the protocol's design begins.

Vendor names are not banned outright, but they may come up only as examples relevant to the MCP specification. If a working group were debating a part of the specification and his company's implementation illustrated the point, Daniel could cite it as an example. The launch post and its sign-up link would have to be published somewhere else.